`com.anthropic.models.messages` is the Anthropic Java SDK package from which the Claude API quickstart imports `Message`, `MessageCreateParams` and `Model`. The client class lives elsewhere: `AnthropicOkHttpClient` is in `com.anthropic.client.okhttp`. The program, `QuickStart.java`, requires JDK 25 or later and either Gradle or Maven on the `PATH`. Gradle users start it with `gradle run`; Maven users run `mvn compile exec:java -Dexec.mainClass=QuickStart`.

```java
import com.anthropic.client.okhttp.AnthropicOkHttpClient;
import com.anthropic.models.messages.Message;
import com.anthropic.models.messages.MessageCreateParams;
import com.anthropic.models.messages.Model;
```